Priya maintains a lab server and wants her colleagues to click something in the team wiki and land in the Claude Desktop app, already connected to that server over SSH. Her first attempt used a Claude Code deep link, and it opened a terminal on each person's own laptop.

That result is expected. A Claude Code deep link is a `claude-cli://` URL, and it always opens a new terminal window locally on the computer where it was clicked. Claude Desktop does not use that scheme. It handles its own links, which start with `claude://`.

For Priya's goal, Claude Desktop has shareable links that open a Desktop session on a remote machine over SSH. She should put one of those Claude Desktop links in the wiki and keep `claude-cli://` links for cases where a local Claude Code terminal session is wanted.